**Keeping a weekly check on AI policy drift**

A weekly check for drift between AI policy and practice does not start by itself in the AI Governance plugin, because the scheduled-tasks integration needed for scheduled execution is not bundled. Users are told to put a recurring weekly reminder in a scheduler of their own. Recordkeeping also waits on a person: until the human acknowledges the sweep's results, the **Last policy sweep** and **gaps_found** fields under `## Outputs` in `CLAUDE.md` stay unchanged. The sweep belongs to the `policy-monitor` skill of `ai-governance-legal` in anthropics/claude-for-legal, invoked as:

```
/ai-governance-legal:policy-monitor
```